**Q: GPLv3 "System Libraries": definition?**

The term depends on another one, "Major Component": a major essential component (kernel, window system and so on) of the operating system the executable work runs on, a compiler used to produce the work, or an object code interpreter used to run it.

An executable work's System Libraries include anything, other than the work as a whole, that meets two tests. It is included in a Major Component's normal packaging without being part of that component. It also serves only to enable use of the work with that component, or to implement a Standard Interface (an official standard, or a language interface widely used by that language's developers) whose implementation is publicly available as source code. The anthropics/skills file THIRD_PARTY_NOTICES.md reproduces GPLv3 for FFmpeg 7.0.2.